The Zoom plugin for Claude, in Anthropic's knowledge-work-plugins repository, includes a Meeting SDK guide called "iOS Common Issues" with an entry on audio route and interruption problems. It tells developers of Zoom Meeting SDK iOS apps to handle audio route changes explicitly. It also says to re-sync the meeting's media state after an interruption, and again after the app returns from the background.